A doc in Claude Docs is a rich-text document saved to your Claude account. It can hold headings, tables, and other formatting, and it can have more than one tab, in the way a notebook has sections. Each doc you create is kept in the Artifacts tab, which means you can find it again from any conversation instead of only the one where it was drafted.